**Review comments on a pull request titled "Cap sessions at five dollars"**

The patch adds a spending limit to a Python service that creates Claude Managed Agents sessions (beta, header `managed-agents-2026-04-01`) on the Claude API. A session is an instance of an agent in an environment, and its `budget` limits list cost, meaning consumption priced at public list rates. The submitted argument was:

```python
budget={"type": "limit", "max_list_cost": {"amount": "5", "currency": "USD"}}
```

**Blocking: wrong unit.** `amount` is a whole number of US cents. `"5"` caps the session at five cents, a hundredth of what the title promises. Five dollars is `"500"`.

**Keep: the string.** A later commit tried `5.00` as a float. Revert it. The API accepts the amount as a string precisely so that no floating-point rounding is applied, and the value must be whole cents.

**Suggested: read the value back.** The response exposes the amount, which makes a unit mistake easy to spot in logs. The same pattern with a $1.25 cap looks like this:

```python
session = client.beta.sessions.create(
    agent=agent.id,
    environment_id=environment.id,
    budget={
        "type": "limit",
        "max_list_cost": {"amount": "125", "currency": "USD"},
    },
)
print(session.id, session.budget.max_list_cost.amount)  # sesn_01... 125
```

Label the logged number as cents.

**Blocking: the new test is too strict.** It asserts that the final list cost never exceeds the cap. Enforcement takes place between model requests, so the request that crosses the cap finishes first and the total can land a fraction beyond it. The test should allow for that.

**Missing: handling for the stop reason.** A session that hits its cap pauses and goes idle with `budget_reached`. The service currently treats every idle session as finished work, and it needs a branch for this case.